Files have disappeared from a bucket, and the owner of a wedding-planning assistant cannot tell who removed them. Several contractors have administrator rights in the same AWS account.

For an Amazon S3 bucket used with Enterprise Frontier Safeguards (EFS) on Claude Platform, account access is powerful. Anyone in that account who can create IAM roles, or who has wide S3 and KMS rights, can read transcripts, review files and file metadata. Such a person can also delete files and cut off Anthropic's access. That is worth weighing before the account is shared.

To record deletions, turn on CloudTrail data events for the bucket. Each delete that a role makes then produces an event naming the role and its source identity. Lifecycle expiry, the scheduled removal done by the bucket's lifecycle rules, does not appear in those events, so a file that simply expired leaves no such record.